Six hours without a user event is the longest that an agent session can work on its own through Anthropic's AWS-delivered service. At that point the session needs reauthentication, and the fix is to send a user-role event of any kind. An unattended overnight job that may pass the 6-hour mark has to plan for that event. The rule applies to Managed Agents sessions on Claude Platform on AWS.